**Checking whether the existing bucket qualifies**

A solo developer runs a knitting-pattern helper on Claude Platform and already maintains one bucket for encrypted safety data. She now wants readable conversation copies without maintaining more infrastructure.

Enterprise Frontier Safeguards (EFS, in beta) lets a Claude Platform workspace select its **Sealed Safety Data storage** bucket for **Safety Case and Transcript storage** as well. The first setting directs encrypted prompts, responses, and model reasoning; the second directs Transcripts (the readable copies) and Safety Cases, always together. She can make the selection at first save or later. One condition applies per storage type:

- Amazon S3: the bucket must be able to receive Transcripts and Safety Cases.
- Google Cloud Storage: the Data retention page must show that setting.

Since the bucket will then hold readable text, she should plan who can read it.